**Identity provider account disabling belongs at the end, not the start**

Disabling an account in the identity provider keeps a person out of a Claude Enterprise organization that requires single sign-on, but Claude sessions opened earlier might survive it. Use this order:

1. Sign the person out of the identity provider.
2. Sign them out of Claude, for example with the Admin API's sign-out-everywhere request (in beta).
3. Remove them from the organization, or disable their account.